In Claude for Financial Advisors, the `/pre-meeting` skill treats all positions that the analytics platform's security search marks `ambiguous` or `none` as one question, however many there are, and never as a reason to skip the analytics. Claude is told to list them together, each with its value, and say what they total. The advisor can answer for all of them at once ("leave them all out" is a complete answer) or name a proxy security for any of them. The analytics then run on the rest, and each excluded position is named in the prep document's Data Note.